A bad token should lead to a `401` on protected tools, because that is the only status on which Claude starts sign-in for a connector with lazy authentication (OAuth deferred until a protected tool is invoked). An exception during token verification breaks this. In the example TypeScript Express MCP server, a thrown error lands in this handler, and public tool calls fail too:

```ts
handleMcpPost(req, res).catch((err) => {
  console.error("mcp request error", err);
  if (!res.headersSent) {
    res.status(500).json({
      jsonrpc: "2.0",
      error: { code: -32603, message: "Internal error" },
      id: null,
    });
  }
});
```

For that reason `isTokenValid()` should report each failing token, including one issued for a different service, by returning `false`.